**More headroom, same rate of accumulation**

Stale tool results pile up at the same speed whether an agent's model has a 200K-token window or a 1M-token one. Moving to the bigger window shifts the hard limit further away without changing how quickly context grows. A builder does gain room to keep more text verbatim and to run lossy steps, like summarizing the conversation, less often. Claude models that offer this 1M-token context include Sonnet 4.6 and Opus 4.6.